**One helper for three kinds of Zoom meeting**

Creating a repeating series, a meeting that attendees register for, or a PMI (personal room) meeting through the Zoom REST API does not take three separate functions. Only the object describing the meeting changes. That is how the three common patterns are written in the meeting lifecycle example of the rest-api skill in the Zoom plugin (`partner-built/zoom-plugin` in Anthropic's knowledge-work-plugins repository on GitHub). All of them go through this function, named `createMeeting`:

```javascript
async function createMeeting(accessToken, meetingData) {
  const response = await fetch('https://api.zoom.us/v2/users/me/meetings', {
    method: 'POST',
    headers: {
      'Authorization': `Bearer ${accessToken}`,
      'Content-Type': 'application/json'
    },
    body: JSON.stringify(meetingData)
  });

  if (!response.ok) {
    const error = await response.json();
    throw new Error(`Failed to create meeting: ${error.message}`);
  }

  return await response.json();
}
```